A fabricated verbatim quote structurally cannot exist in the Claude for Healthcare contracts skill, its README claims, because schema triggers check every exact citation against `documents.content` as it is inserted and no citation can change afterwards. Evidence that is not contiguous, like table cells, forms a narrow exception: the model attests to it and an audit reference is recorded in place of substring verification. Those citations are called `judged`, and the kind of each citation is stored in `citations.kind`.